Releases 0.16.x and earlier of self-hosted Claude Managed Agents put session files at risk when they are the target of a redeploy, the rollback method that starts the old release on the migrated database. Sessions can lose their files when such a release starts. Copy the files that you need beforehand. Recovery afterward is possible only on Docker Compose, which leaves Kubernetes operators relying on the copies that they made.